# How to request token usage from the legacy Claude Enterprise report

Get Token Usage Over Time is a Claude API endpoint that returns an organization's token usage divided into time buckets. It works for organizations on a Claude Enterprise plan, and the API key must have the `read:analytics` scope. This report is legacy, so a new integration should call `GET /v1/organizations/analytics/usage` in the Usage and Cost Analytics API. The steps below suit an existing integration.

1. Store the key in the `ANTHROPIC_API_KEY` environment variable. The request sends it as a bearer token in the `Authorization` header.
2. Pick a start time. `starting_at` is the only required query parameter, and it takes a timezone-aware RFC 3339 timestamp no earlier than `2026-01-01T00:00:00Z`. On the first page it must also fall on a UTC day at most 456 days before the current UTC day.
3. Send the request with cURL:

```bash
curl -G https://api.anthropic.com/v1/organizations/analytics/usage_report \
    -H 'anthropic-version: 2026-10-21' \
    -H "Authorization: Bearer $ANTHROPIC_API_KEY" \
    -d 'starting_at=2026-09-01T00:00:00Z'
```

Together, `-G` and `-d` pass `starting_at` as a query parameter on this GET request. The `anthropic-version` header, set here to `2026-10-21`, is optional.

4. Parse the 200 response. It is one JSON object with five fields at the top level: `data`, which holds the time buckets, then `data_refreshed_at`, `has_more`, `next_page` and `organization_id`.

Because the call omits `bucket_width`, the buckets are daily (`1d`). With `ending_at` also omitted, the range ends at the earlier of now and 31 days after `starting_at`.